`kubectl create namespace` and `kubectl label namespace` set up the two namespaces of a self-hosted Claude Managed Agents install on Kubernetes, `cma-server` and `cma`. Each one gets the same pair of pod security labels. For the server's namespace:

```bash
kubectl create namespace cma-server
kubectl label namespace cma-server pod-security.kubernetes.io/enforce=restricted pod-security.kubernetes.io/enforce-version=latest
```

Repeat both commands with `cma` for the sandboxes' namespace. The person running the install needs cluster-admin rights or the equivalent, since namespaces, Roles, and a ClusterRoleBinding are created along the way.